**`--system-prompt`, `--agent`, and the git snapshot in Claude Code `-p` runs**

The `--system-prompt` and `--system-prompt-file` flags replace the system prompt in a non-interactive Claude Code run started with `-p`. So does running a custom agent that has its own prompt, chosen with `--agent` or the `agent` setting. Any of these starts the session without the git status snapshot (branches, `user.name`, `git status` output, recent commits), even if `includeGitInstructions` is `true`. To retain the snapshot outside bare mode, skip the custom agent and supply your instructions through `--append-system-prompt`.